**Questions and answers: when the ledger data is incomplete**

These answers describe tax-season-organizer, a skill in Anthropic's small-business plugin, as its Connector Query Guide instructs Claude. The skill's quarterly mode uses profit and loss figures, and its year-end mode lists contractor payments for 1099s.

**What replaces Xero's 1099 summary when it is unavailable?**
Paid bills do. Claude calls `get_bills` with `include_line_items=true` and status `PAID`, and groups the results by `contact.name`. Bills coded to goods, refunds and transfers are excluded. The same read can also cross-check a summary that did come back.

**What if QuickBooks shows almost no 1099-eligible vendors?**
The guide calls this a common issue, since many QuickBooks users do not apply the tag. When the "1099 eligible" filter returns few or no results, Claude is told to pull all vendors with significant payment totals and to note this in the output. The user or the accountant classifies them.

**What if QuickBooks returns totals without payees?**
The skill first attempts the live QuickBooks MCP connector, and vendor-level records that carry name, amount and account category are used as they are. A response holding only category-level totals leads to a request for a CSV upload. The user exports a Transaction List by Vendor report, found under QuickBooks → Reports → Expenses → Transaction List by Vendor and filtered to the tax year.

**What if the QuickBooks books are on accrual basis?**
In quarterly mode, cash basis is used when QuickBooks is set that way. With accrual books, Claude notes the basis in the output, and the accountant should confirm which one to use for estimated taxes.

The plugin states that it does not provide financial, tax, legal or HR advice, and that outputs should be reviewed by the user and, where appropriate, a qualified professional before use.